**We use the egress gateway with self-hosted Claude Managed Agents. Were any credentials readable from the sandbox, and should I rotate them right now?**

Some may have been. Look for `environment_variable` credentials whose value contains `%25` or ends in `%2`. On earlier releases, code running in a sandbox could read those values, and they stay valid until you replace them.

The order matters. Upgrade every egress gateway first, and replace the affected credentials after that, so that the replacements aren't exposed as well.